# Questions and answers: an export tool that won't deliver its file to Claude

These answers are for developers whose remote MCP server returns files to Claude as downloads, using the experimental extension `io.modelcontextprotocol/files`. The tool returns a target, which is a storage URL with its headers, and Claude fetches it with a `GET`.

**My Python server answers `500` and logs "Task group is not initialized". Why?**
You mounted `app` in another app. Run it as its own process.

**What do `421` and `403` mean here?**
A `421`, or a `403` with `Invalid Host`, calls for listing your host name in `allowed_hosts` (Python) or `hostHeaderValidation` (TypeScript). A `403` with `Invalid Origin` sent to a browser-based client calls for the client's origin in `allowed_origins` (Python) or its host name in `originValidation` (TypeScript).

**The tool ran, but an error appears where its result should be.**
Search the response for a copy of the download URL outside its target, and for a header name listed twice. Check the size too: a response that returns a file must stay under 1,000,000 bytes with room to spare, and the bytes at the target don't count.

**I returned a target, and storage never saw a `GET`.**
Make sure that Claude Code isn't in plan mode. Check the URL's host against the file transfer requirements and the target against the rules for targets. An `include` target has its own rules as well.

**Storage served the `GET`, and the download still failed.**
Compare its status, size, digest, and `ETag` with what Claude expects. A whole file is sent with `200` and a range with `206`, and a redirect fails the download.